The launch checklist for a podcast show-notes generator has one line left blank: how long to wait after connecting a bucket before sending listeners' traffic through. The workspace had no bucket until this morning, when the developer attached one for Enterprise Frontier Safeguards (EFS), which is in beta on Claude Platform.

A new workspace, or one that had no bucket, usually starts using customer-owned storage within 10 minutes. Customer-owned storage means that encrypted prompts, responses and model reasoning are written to a bucket in your own cloud account. The switch can take longer than 10 minutes, so a fixed timer from the moment of saving is unreliable. The developer should watch the bucket for the first new object, then wait 10 more minutes. Checks and the move to production come after that second wait.